Creating a Zoom user takes five pieces of user information in the Zoom plugin's examples (anthropics/knowledge-work-plugins): `email`, `type`, `first_name`, `last_name` and `password`, where a type of 1 means Basic and 2 means Licensed. They are grouped in a `user_info` object beside an `action` field in the JSON body. The request authenticates with an access token and declares its format through these headers:

```javascript
headers: {
  'Authorization': `Bearer ${accessToken}`,
  'Content-Type': 'application/json'
}
```

Body and headers go by POST to `https://api.zoom.us/v2/users`.